# Briefing for supervisors: reading the floor view from the top down

**Subject:** the floor schematic in the report produced by `daily-production-report`, a skill in the Claude for Manufacturing plugin (anthropics/claude-plugins-official).

**Safety comes first.** The safety block is the first thing under the title and sits above the schematic. On the drawing, a machine with a safety-flagged diagnosis record has an outline in the critical colour and says "see safety block". When a record was blocked because its `safety_flagged` value is missing, the record adds no colour, and the machine reads "blocked, safety status unknown".

**Check freshness next.** The schematic is placed below the freshness banner and repeats the point in its own line: "State as of the last export, [timestamp]. Not live." If an export is missing, that is the banner's first row, and the machines show "no data" instead of yesterday's numbers.

**Read the words as well as the colours.** Every machine prints a word or glyph with its state. The state words are `OK`, `WATCH`, `POOR`, `DOWN`, `NO DATA`, `OEE N/A` and `UNCONFIRMED`, where OEE is overall equipment effectiveness. When space is tight the name is shortened, the state word stays, and text is never made smaller than the house `--text-xs` size. Full names are in the table.

**Finish with the lists under the drawing.** Nothing is silently dropped:

- An asset in the data with no machine on the plan appears, with its figures, under "Not on the floor plan".
- A drawn machine with no asset appears under "On the plan, not in the data".
- An asset that turned up in the data after the layout was confirmed, and is on neither list, goes under "Not on the floor plan" marked "new since the layout was confirmed". The skill does not place it on the drawing.